To see which workspaces are on the workspace list of an OpenTelemetry destination registered with the Claude API, a caller needs a dedicated request, because the list of an `include` or `exclude` telemetry destination is absent from the destination object. The results come ordered from the newest entry to the oldest. The beta endpoint that does this is `GET /v1/organizations/telemetry_destinations/{destination_id}/workspaces`, named List Telemetry Destination Workspaces.